"We need a chance to fix issues before access is cut off" is a line a customer can say to a vendor when asking for a 15-day cure period. A request for a higher liability cap is paired in the same way with a line about handling client data and reflecting actual risk. These pairings fill a table headed Flag, Ask and Framing, called the negotiation playbook, in `flagged-summary-saas.md`, the worked example for the contract-review skill in Anthropic's Small Business plugin.